A script that reports changes to an organization's Claude inference regions splits every value on commas. It worked until one morning it listed "unrestricted" as if that were a region, and the site reliability engineer who owns it went looking for the right format.

The values come from the `updates` entries of the `org_data_residency_updated` activity in the Compliance API feed (`GET /v1/compliance/activities`), and their format depends on the entry's `type`. For `allowed_inference_geos`, both `previous_value` and `current_value` are either a comma-separated list of geo codes, such as 'global,us', or the literal 'unrestricted'. For `default_inference_geo`, each is one geo code.

```json
{"type": "allowed_inference_geos", "previous_value": "unrestricted", "current_value": "global,us"}
```

The fix is to branch on `type`, check for 'unrestricted' before splitting, and leave the default geo as a single code.